A tabletop-miniatures shop wants one Python script that reads its finished bulk Claude job and routes each painting guide: publish the good ones, flag the failures, note those that ran out of time.

Anthropic's Python SDK handles this with `client.messages.batches.results(batch_id)` from the Message Batches API. Iterating over it streams the results file in memory-efficient chunks, one result at a time. Each item has `result.custom_id`, which identifies the request, and `result.result`, whose `type` suits a `match` statement:

```python
import anthropic

client = anthropic.Anthropic()
batch_id = "msgbatch_01HkcTjaV5uDC8jWR4ZsDV8d"

for result in client.messages.batches.results(batch_id):
    outcome = result.result
    match outcome.type:
        case "succeeded":
            print(f"Publish {result.custom_id}")
        case "errored":
            print(f"Flag {result.custom_id}")
        case "expired":
            print(f"Timed out {result.custom_id}")
```

A fourth type, `canceled`, exists and can get its own case.